A machine learning engineer at a sales software company has two headaches. His classifier treats every hesitant prospect alike, and each new task seems to need its own separate setup.

Anthropic's case study on Attention, which integrated Claude Haiku, Sonnet and Opus into its sales platform, addresses both. It says Claude consistently outperformed alternatives in understanding intent. Sales calls carry subtext: a prospect who says "we're evaluating options" means something different from one who says "we're not in a position to move forward this quarter." The case study describes Claude evaluating calls with the sophistication of a seasoned manager. On the second problem, Claude followed complex system prompts (the standing instructions a developer gives a model) precisely. Because of that, Attention's engineering team could support a wide variety of sales tasks without building a separate pipeline for each one.